**Why a file read runs with no rule configured**

In a Claude Agent SDK session, reading a file inside the working directories or running a read-only Bash command can be approved even though the developer wrote no rule for it. Claude Code clears such calls at the same stage where it consults entries from `allowed_tools` and settings.json. That stage is the allow rules step. A match there approves most calls, but not all, since some exceptions exist.